# Design note: keeping the token endpoint apart from the API in a Claude Tag authorization server connection

In Claude Tag's federated agent access, an authorization server connection presents Claude's identity token to your token endpoint and receives an access token for calling your APIs. One rule shapes the host layout: that access token must never be sent back to the server that issued it.

**Where the rule is enforced.** The connect dialog accepts hosts that cover the token endpoint's host only when **Allowed API paths** are listed too. Every request is then checked against the same rule. If a connection's hosts cover the token endpoint, as `*.example.com` covers `auth.example.com`, and no paths are listed, each request fails with HTTP 403: "request blocked: this credential's allowed hosts include its own token endpoint; an admin must remove the token endpoint's host from the allowed hosts". Given the dialog's check, this message isn't expected.

**Separate hosts.** Name only the APIs that Claude calls with the returned token, such as `api.example.com`. To repair an existing connection, set **Allowed hosts** in its **Edit connection** dialog and drop any wildcard that reaches the token endpoint's host.

**Shared host.** When the API and the token endpoint live on one host, either move one of them, or remove the server and connect it again with **Allowed API paths** listed.

**Limit of path lists.** Some paths contain something that **Allowed API paths** can't hold, and some sit in the token endpoint's folder. Claude has to use another path in those cases, or the API has to move to a different host, after which you connect the server again with **Allowed API hosts** that leave out the token endpoint's host.

Making these changes requires an organization Owner, or an admin with full Claude Tag management permission.